**Q: What goes in the URL when updating a Claude plugin marketplace: its name, like `engineering-tools`?**

Not the name; use the marketplace's ID. In the Update Plugin Marketplace endpoint of the Claude Plugins API, `POST /v1/organizations/plugin_marketplaces/{marketplace_id}`, the path parameter `marketplace_id` is a string holding the plugin marketplace's ID, and those IDs begin with the prefix `marketplace_`. An example is `marketplace_01HxQ3v9KpZ2mTn8RwLc4Ys7`, which gives this path:

```
POST /v1/organizations/plugin_marketplaces/marketplace_01HxQ3v9KpZ2mTn8RwLc4Ys7
```

The ID must belong to one of your organization's own marketplaces, since a member's personal marketplace returns 403. The Plugins API works for Claude Enterprise organizations only, and not where HIPAA readiness is enabled.